Mei-Ling set up a fresh laptop with only a Rust toolchain, and the tests of Anthropic's Rust SDK seem to want a local stand-in for the API. She needs to know what starts it and how to control it.

The anthropic-sdk-rust `CLAUDE.md` explains that where `./scripts/mock` exists, `./scripts/test` starts a mock API server on port 4010. It skips that step if one is already up or if `TEST_API_BASE_URL` is set. The mock server needs Node, which her laptop lacks, so she installs it.

She can also run the server on its own with `./scripts/mock`. It serves `scripts/mock-spec.json.gz` unless she passes a spec path or URL, and `--daemon` runs it in the background:

```
./scripts/mock --daemon
./scripts/test
```

With a mock server already up, `./scripts/test` doesn't start another.